Iterating over all members of an Anthropic organization in Java needs only an ordinary for-each loop, because the Java SDK can fetch later Claude Admin API pages itself. The method that enables this is `.autoPager()`, chained after the list call. Request options are assembled with a builder, here `UserListParams.builder().limit(10).build()`, and such builders come from `com.anthropic.models.beta.organization.*`.

```java
var params = UserListParams.builder().limit(10).build();
var members = client.beta().organization().users().list(params);
for (var user : members.autoPager()) { /* ... */ }
```